A hotel group's IT technician, Diego, has just linked a booking service to an internal report. The link shows no error, yet he cannot tell whether it reaches the right account or returns real data. He wants a small test that looks at things and changes nothing.

A test of that kind is a health check, and `api-connection-validation` designs one. The skill is part of API Connections - Automations.app, a plugin by Automations.app in the Claude marketplace. The listing describes the check as bounded and read-only, and names four things it verifies: account identity, approved scopes (the permissions granted to the connection), selected resources and a real data response. Account identity settles whether Diego has the right account, and the real data response settles whether data comes back. The skill designs the check for him, and he gets it by choosing "Add to Claude" on the plugin's listing.